**Q: When the idle timeout on my self-hosted worker expires, does the whole process shut down? And does every kind of idling count toward it?**

The outcome depends on which `ant` CLI command is serving the Claude Managed Agents (beta) session. `ant beta:worker run`, which handles a single claimed session, exits when the `--max-idle` timer runs out. `ant beta:worker poll`, which claims work from the queue, stays up and moves on to the next work item.

One kind of idling is excluded: time that a session spends idle with a `requires_action` stop reason does not count. The limit defaults to `60s`, and `0` turns it off. A poller with an `--on-work` script ignores `--max-idle`, so in that setup the flag goes on `ant beta:worker run`.